`message_count`, `distinct_user_count` and `distinct_conversation_count` are the three activity metrics in each `data` row returned by Get Chat Project Usage, the beta Claude API endpoint `GET /v1/organizations/analytics/apps/chat/projects` (Claude Enterprise plan, `read:analytics` scope). `message_count` is the number of messages sent in the project on the requested day. `distinct_user_count` counts the distinct users who used the project. `distinct_conversation_count` counts distinct conversations in the project, and it is null on aggregated rows where a distinct count cannot be computed.